**Annotated trace: one operator message and one file delivery on the Claude API**

This `messages` excerpt comes from an agent on a Claude model with preserved thinking, where editing earlier content can invalidate later thinking blocks and cause a 400 error. The model also accepts mid-conversation `role: "system"` messages.

```json
[
  {"role": "assistant", "content": [
    {"type": "thinking", "thinking": "", "signature": "..."},
    {"type": "tool_use", "id": "toolu_01", "name": "run_tests",
     "input": {"path": "tests/"}}]},
  {"role": "user", "content": [
    {"type": "tool_result", "tool_use_id": "toolu_01",
     "content": "2 failed, 48 passed"}]},
  {"role": "system", "content": "Plan mode is off. You can edit files."}
]
```

1. The thinking block travels back with the open tool call so that Claude completes the round with its reasoning. Had the turn held several thinking blocks with nothing between them, they would be checked together: all sent or all omitted. An omitted block never returns.
2. The operator's instruction comes last, behind the user message whose `tool_result` matches `toolu_01`.

Later the application needs Claude to see `AGENTS.md`, which other people can edit, so it writes the call itself:

```json
[
  {"role": "user", "content": "Run the tests again."},
  {"role": "assistant", "content": [
    {"type": "tool_use", "id": "toolu_app_agents_md_1", "name": "read_file",
     "input": {"path": "AGENTS.md"}}]},
  {"role": "user", "content": [
    {"type": "tool_result", "tool_use_id": "toolu_app_agents_md_1",
     "content": "The file's text"}]}
]
```

3. The pair follows the next user message, with the result directly behind the call, and Claude answers afterward.
4. `read_file` was declared on the first request; adding it later through a system message also works. The application answers Claude's own calls to it as well.
5. Both messages remain in the history. When the file changes, a further pair is appended under a new `id`.